**HTTP 400 from a Messages API request with async tools**

The status code 400, paired with the error type `invalid_request_error`, is what the Claude Messages API returns for its named async tool errors. Two of them are `a request with a running or late result needs an entry for the wait tool` and `must leave the wait tool available after its last message`. The API sends this response before it calls Claude. Two cases differ: batch processing marks such requests as `errored`, and a message thread can also answer with a 404.